Long back-and-forth blurs agreements. A user might drop some example inputs from an eval of their Claude app, ask for others, then reverse an earlier change, until the user and Claude may each remember a different list. The remedy is one message that restates the final version, followed by one more confirmation before anything is built on it. The `claude-api` skill's `/claude-api build-eval` workflow does this for refined inputs and refined grading methods alike.